**Worked example: a Zoom RTMS bot that keeps dropping**

Suppose a developer runs the RTMS (Real-Time Media Streams) bot from `skills/rtms/examples/rtms-bot.md`, a file of the partner-built Zoom plugin in Anthropic's knowledge-work-plugins GitHub repository. The bot connects, loses its connection, reconnects multiple times and finally gives up. The file's troubleshooting advice covers four failure modes (webhook never arrives, signaling handshake fails, keep-alive timeout, frequent reconnections), and this symptom is the fourth.

The relevant logic runs when a WebSocket closes. This excerpt omits the logging lines:

```javascript
this.reconnectionAttempt++;

if (this.reconnectionAttempt > this.config.reconnect_max_attempts) {
    this.cleanup();
    return;
}

// Exponential backoff: 2s, 4s, 8s...
const delay = this.config.reconnect_base_delay_ms 
              * Math.pow(2, this.reconnectionAttempt - 1);
```

The developer starts with the two settings the excerpt reads. The guide suggests raising `reconnect_max_attempts`, giving 5 instead of 3 as its example, which lets the bot try more times before cleaning up. If the network is slow, it also suggests a larger `reconnect_base_delay_ms`, which lengthens every wait in the sequence.

Next come the guide's two other recommendations for this symptom. The developer watches server resources, namely CPU, memory and network, and checks for rate limiting, which the guide links to too many connection attempts.

Suppose the closures also carry the message "Keep-alive timeout". That message belongs to the third failure mode, which has its own advice. Among those checks, the developer verifies that the ping/pong implementation (the keep-alive pings and their replies) is correct and confirms that a firewall or proxy is not blocking WebSocket pings.